**A hosts-only Claude Tag allow entry doesn't cover `POST`**

An allow entry added to a Claude Tag Bundle with nothing but a host covers all paths, yet only port `443` and the methods `GET`, `HEAD` and `OPTIONS`. A `POST` falls outside it.

```json
{
  "match": {"hosts": ["example.com"]},
  "action": {"type": "allow"}
}
```

With `{"type": "block"}` as the action, the same body reaches all ports, methods and paths. The difference comes from the defaults that the Claude Tag API, a beta for Claude Enterprise organizations, applies to omitted `ports`, `methods` and `path_patterns` fields in `match`.